**The warehouse isn't on the list**

Kwame, an analytics lead, hooked the data warehouse up to his team's Slack assistant yesterday. Today he asks `@Claude what can you access from this channel?` in `#revenue-metrics`, and the answer names the issue tracker but leaves the warehouse out.

In Claude Tag (Claude working in Slack channels, available on Team and Enterprise plans), a missing tool is diagnosed on the admin page. Kwame goes to `claude.ai/admin-settings/claude-tag` and opens the **Claude's connectors** tab under **Claude's access**, which lists each service Claude connects to.

What he finds decides the fix. If the warehouse isn't on that tab, he connects it again. If it is listed, he opens its page and checks that it applies to `#revenue-metrics`, the channel where he asked the question.